Ruth leads a church whose members differ widely: some like to read, others prefer short videos. She would like to give them something between Sundays, but preparing it by hand takes hours that she doesn't have.

Anthropic's case study of Pulpit AI reports that the tool drastically reduces pastors' content creation time, turning hours into minutes. It transforms a single sermon into multiple pieces of content, providing "spiritual nourishment" throughout the week and catering to diverse learning styles and preferences. So although it is designed for pastors, congregations are affected too.

Founder and CEO Michael Whittle explained the purpose: "Our goal is for the local church pastor's voice to be the loudest in a Christian's life." For Ruth, the weekday material would come from her own sermon.